**Q: Where should the test cases for our eval come from, and who writes the skill?**

Both come from the team that does the work. Anthropic's guide "The AI investment firm" covers them in one getting-started step, "Build the eval and write the skill." For the eval, which is the test that shows when a process is ready for the next stage, the guide recommends building the test set from the team's real work. For the skill, it recommends having the people who do the work best write down how they do it.

If reconciliation is the chosen process, the test set draws on the team's actual reconciliations, and its strongest reconcilers write the skill.